**Giving Claude reference material and examples in one call**

Help articles and sample replies can reach Claude without a multi-step build. The application's code finds the articles relevant to a support ticket, adds a few earlier replies worth imitating, and sends all of it together with the ticket. Claude returns one answer. Many features on Claude Platform usually need nothing beyond this design, which is called a single request: one call to the Messages API.